A greenhouse controller lets Claude adjust nutrient dosing through a tool. To react faster, the developer fires the pump command as soon as a well-formed tool request shows up in the response, without reading how the response ended.

That order is unsafe on the Claude API. A refusal can arrive after a complete `tool_use` block, the content block that holds a tool call. When it does, `stop_reason` is `"refusal"` in place of `"tool_use"`, and the block may still be in `content` looking valid. A tool call from a refused response must not be run.

In Python, on the parsed JSON body, with the app's own two functions:

```python
if response["stop_reason"] == "refusal":
    discard(response["content"])
elif response["stop_reason"] == "tool_use":
    run_pump_commands(response["content"])
```

When streaming, wait for the `message_delta` event, whose `delta` carries `stop_reason`, before dosing anything.